A desktop extension, in Claude Desktop, is a local MCP server packaged as an `.mcpb` file. MCP is the open standard that the server is built on, and "local" means that the server runs on the member's own computer, where it can use files and tools. The member is the one who installs it in Claude Desktop. On Team and Enterprise plans, administrators can control which desktop extensions their members are able to install.